**One unsafe value discards the entire report**

A single value that is not in a safe form is enough for a helper's whole report to be thrown away. Values that do come through are never executed as commands, and every finding is put in front of the user for confirmation before use. These checks are made by the Champion Kit plugin's commands in Claude Code on the output of `repo-scout`, the file-reading agent to which they hand their reading.